**"no matching active helpers": dismissing subagents**

The reply "no matching active helpers" means that none of the IDs the lead agent named belonged to an existing, unfinished helper task. In the Claude Cookbook's async subagents pattern for the Anthropic Python SDK, unknown or already finished helpers are skipped. Those that match are cancelled, given the status "done" on the shared message hub, and awaited with `asyncio.gather(..., return_exceptions=True)`. At least one ID must be sent. The custom tool behind this is `kill_subagents`, whose input schema is:

```python
"input_schema": {
    "type": "object",
    "properties": {
        "subagent_ids": {"type": "array", "items": {"type": "string"}, "minItems": 1}
    },
    "required": ["subagent_ids"],
},
```